How much work can one machine take on at month end? An expense-reporting startup runs self-hosted Claude Managed Agents with `store.backend: postgres` and plans to set `scheduler.max_concurrent_turns: 200`, expecting subagents to share those 200 slots with everything else.

The real capacity is higher. `scheduler.max_concurrent_turns` (`CMA_SCHEDULER__MAX_CONCURRENT_TURNS`, minimum `1`) is the most turns that one server runs at once, and the server adds slots reserved for subagent turns alone. Those extra slots number a quarter of the setting, and never fewer than `4`. At the default of `128`, that makes 128 turns plus 32 subagent turns. At `200`, it makes 200 plus 50.

Agents in workflow runs have their own limit of the same size as the setting, which would also be 200 here. The setting applies only to the `postgres` store backend.